**Would tuning temperature have rescued a basic classification prompt, the kind with no examples in it?**

It didn't in the Claude Cookbook classification guide's Promptfoo evaluation, recorded on the older `claude-haiku-4-5` with 68 insurance tickets. The simple prompt hovered around 70% at every temperature from 0.0 to 0.8. That indicates that without RAG (retrieved labeled examples) or chain-of-thought (step-by-step reasoning), the model relied mainly on the category definitions.

RAG without chain-of-thought did far better in the same run, at about 89–94% across temperatures: 94.12% at T=0.0 and 89.71% at T=0.8. On current Claude models the question no longer arises, because they do not accept `temperature`.